# Troubleshooting Managed Agents Session Events on Amazon Bedrock

These entries cover session events and the beta List Events endpoint, `GET /anthropic/v1/sessions/{session_id}/events`.

## Listing events fails with a 400 error when `types[]` is set

Check whether the filter names `agent.mcp_elicitation` or `user.mcp_elicitation_response`. A service without support for MCP elicitation rejects a request containing either value. Remove them and send the request again. The filter's values have to match the `type` field of events, as `user.message` and `agent.tool_use` do, and a request with no `types[]` at all returns every type.

## Sending `user.define_outcome` fails with a 400 error

Outcomes are not available on Amazon Bedrock, so this failure is expected even though the type appears among the filter values. If the error carries details, `error.details.error_code` reads `feature_unsupported_on_platform`. Details are not always present, so error handling should tolerate their absence.

## An event has no `processed_at` field

The event is still queued. Events of type `user.message`, `user.interrupt`, `user.tool_confirmation` and `user.custom_tool_result` leave the timestamp out until they have been processed. Code that parses the field must treat it as optional.

## A time filter selects different events than expected

Two details commonly explain the mismatch. First, the `created_at` filters are evaluated against `processed_at`, so the time of processing decides whether an event falls inside the window. Second, the suffix controls the boundary: `created_at[gt]` and `created_at[lt]` are exclusive, whereas `created_at[gte]` and `created_at[lte]` are inclusive. All four expect date-time values.